The move from treating AI as process automation to treating it as a strategic thought partner had a specific trigger at one AI upskilling company. Its earlier internal use cases were mostly on the operations team. Then its leaders tried Claude for board meeting preparation in August 2023 and had, in COO Taylor Malmsheimer's words, a moment of "My God, this can be a partner in developing that IP, in this thinking and preparation." IP here means intellectual property, and the company, profiled in an Anthropic case study, was Section.